Some of the reference merchant agent in anthropics/commerce-agents is shared and some is specific to it. The shared part is the set of mechanisms in `commerce_common/`. What the agent keeps as its own is the prompt, the tools, the gates and the executor. One rule covers all of its tool output without exception: each result returns to the agent wrapped in a fence, which `merchant_agent/fencing.py` names `MERCHANT_FENCE`.